**Where to collect gateway metrics and audit records**

Metrics, opt-in logs and traces, and audit records end up in systems the operator runs. OTLP (OpenTelemetry Protocol) telemetry starts in the Claude Code CLI, passes through the gateway and lands in the operator's collector. Audit records leave on the gateway's stderr stream and are picked up by the operator's aggregator. Anthropic is not a destination for either stream: Claude apps gateway forwards neither its audit log nor this telemetry there.